Every few seconds, a bus-arrival assistant built in Go fetches vehicle positions through a tool, and the stale answers stay in the conversation. The developer wrote a loop that walks the history and blanks out old outputs before each request to Claude.

Clearing old tool results is one of the context-editing edits of the Claude API, available in beta. In the Anthropic Go SDK it takes the beta constant `anthropic.AnthropicBetaContextManagement2025_06_27` and an `OfClearToolUses20250919` entry in `ContextManagement.Edits`.

```go
Betas: []anthropic.AnthropicBeta{anthropic.AnthropicBetaContextManagement2025_06_27},
ContextManagement: anthropic.BetaContextManagementConfigParam{
    Edits: []anthropic.BetaContextManagementConfigEditUnionParam{
        {OfClearToolUses20250919: &anthropic.BetaClearToolUses20250919EditParam{ /* ... */ }},
    },
},
```

These fields sit on `anthropic.BetaMessageNewParams`, which is passed to `client.Beta.Messages.New`. The edit struct takes `Trigger`, `Keep` and `ClearAtLeast` settings. The compaction beta, `compact-2026-01-12`, is not the one this edit uses.